Kenji is writing a desktop assistant that connects to whichever Model Context Protocol (MCP) servers its users install. He has started a hand-kept list of the servers that allow results to be fetched later, and the list is always out of date.

The design in SEP-1686, the MCP tasks proposal created 2025-10-20, removed the need for such a list. A task tracks a request by ID so that its result can be retrieved afterward. After sending a task-augmented request, the client races two paths:

1. Wait for the original request's response.
2. Wait for the `notifications/tasks/created` notification, then poll.

The client uses whichever path completes first, which gives graceful degradation with no capability negotiation or version detection. SEP-1686 is a historical record of the experimental `2025-11-25` feature, and Kenji should verify the pattern against the current MCP specification, which is authoritative.